**Spotting when a subagent starts work or recovers from an error**

Suppose a client displays the progress of subagents in a Claude Managed Agents (beta) multiagent session. It needs a signal for the moment an agent's thread becomes active, and the session stream gives one as `session.thread_status_running`. It may also want to show that a thread ran into an error of the retryable kind. In that case the thread is rescheduling, and the event that reports this is `session.thread_status_rescheduled`.